**Q: What is Token Weather? I saw it mentioned next to Claude Code and have no idea what it does.**

Token Weather is a Claude Code mod that draws a live forecast of your context window in the band above the prompt. A mod is a plugin with a hooks module that can change what Claude Code does and draw its own UI. This one lives in the GitHub repository anthropics/claude-code-playground, in the folder `claude-code/mods/token-weather`. Of the three mods in that repository it is the smallest: a single hooks module that reads real usage figures and draws one line of UI. The repository shares it as-is, and it is not an official Anthropic product.